`model.effort` controls how hard Claude works on each inference call made by a Managed Agents agent. The five levels are `low`, `medium`, `high`, `xhigh` and `max`, and the level is returned as an object with a `type` field. In the agent returned by the Claude API's `POST /v1/agents` (beta, `anthropic-beta: managed-agents-2026-04-01`), `effort` is always present. When the request does not supply it, it is resolved to the per-model default at save time.

```json
{"effort": {"type": "high"}}
```